**`verify` and `simplify` skills as a pre-commit step in Claude Code**

A skill named `verify` or `simplify` gets special treatment in Claude Code v2.1.286 or later. If it is in place when the session starts, Claude Code's commit instructions tell Claude to run it right before each commit. Changes to docs or tests are exempt. Three conditions must hold at session start: the skill loads from the enterprise, personal or project location, Claude is able to invoke it, and the `includeGitInstructions` setting has not been turned off. A skill here means a folder holding a `SKILL.md` file of instructions.